Being an Opus or Sonnet model does not guarantee an Azure-hosted version on Microsoft Foundry. Five of them lack one and must be deployed with the Hosted on Anthropic option. They are Claude Sonnet 4.6 (`claude-sonnet-4-6`), Claude Opus 4.6 (`claude-opus-4-6`), Claude Opus 4.7 (`claude-opus-4-7`), the deprecated Claude Opus 4.5 (`claude-opus-4-5`) and Claude Opus 5.6 (`claude-opus-5-6`). The last also carries a 30-day data retention requirement as a Covered Model, which applies unless you qualify to use it with zero data retention.